**Our lookup service on the Claude API got pricier after we enabled automatic prompt caching. Every call ends with records fetched for that one query. How is that possible?**

Automatic caching, the top-level `cache_control` field, puts its breakpoint on the last cacheable block, which in your prompts falls after the fetched records. Cache writes cost a premium over normal input, and no later request repeats those records, so you pay to store bytes that are never read back. For prompts ending in retrieved rows, per-request context or a one-off question, that is a pure surcharge.

Check the `usage` object for the signature: `cache_creation_input_tokens` shows up on every request, while `cache_read_input_tokens` never grows to cover the whole shared prefix. The fix is an explicit `cache_control` marker at the end of the shared portion.